**Q: What's the "graph" in Atlassian Teamwork Graph CLI, and what does it do for a coding agent?**

The plugin is powered by Atlassian's context graph. According to the plugin's Claude marketplace listing, Teamwork Graph CLI uses it to map four kinds of things across your tools: people, content, activities and relationships. The listing says the mapping is done "in a permission-aware way." Its stated purpose is that an agent such as Claude Code can both query and act across your whole organization from the terminal. Querying would be something like asking for your open Jira issues, and acting would be something like linking an issue to an epic.